An Agent Skill built for the Claude API has to work offline and without adding software as it runs. API Skills execute in the code execution tool's sandboxed container, and that container offers neither network access nor runtime package installation. A Skill whose instructions or scripts fetch a web page, or install a library before doing their work, depends on something the Claude API environment does not permit.